The Claude Tag usage page (`claude.ai/admin-settings/usage/claude-tag`) shows how much an organization has spent on Claude's work in Slack, broken down by channel. One kind of usage is left out of those figures. Anything covered by a promotional credit isn't counted on this page and appears as $0.00. During a pilot that a promotional credit pays for, the breakdown reads $0.00 even though Claude has been working in the channels.